# Choosing an install method for the Anthropic CLI

Three routes put `ant`, the Anthropic CLI for the Claude API, on a machine. The right one depends on the operating system, the tools already present and whether the version must be fixed.

| Situation | Route |
|---|---|
| Linux, WSL or macOS, no sudo rights | Install script |
| macOS with Homebrew | `brew install` |
| An exact version is required | Install script with a version argument |
| Building from source | `go install`, Go 1.26.11 or newer |

**Install script.** It delivers the latest release and needs no sudo. Upgrading uses the same line: run it again.

```sh
curl -fsSL https://platform.claude.com/install/ant.sh | sh
```

**Homebrew**, for macOS:

```sh
brew install anthropics/tap/ant
```

**From source.** Confirm that the Go toolchain is 1.26.11 or later first.

```sh
go install github.com/anthropics/anthropic-cli/v2/cmd/ant@latest
```

**When the version matters.** Suppose a build machine must use Amazon Bedrock. `ant` supports that from 2.15.0, selected by `ANTHROPIC_BEDROCK_REGION` or `--bedrock-region`. A team that wants every build machine on the same qualifying release ends the pipe with `sh -s X.Y.Z`, substituting the version:

```sh
curl -fsSL https://platform.claude.com/install/ant.sh | sh -s 2.15.0
```

A qualifying version does not guarantee that Bedrock is chosen. `ant` takes the first credential source that matches, and the Bedrock check follows the Microsoft Foundry settings. It precedes the active or default profile on disk.